**Q: How did Lyft pick Claude over other AI models for customer support?**

Lyft's team ran comprehensive tests across multiple models, looking at quantitative performance and at qualitative factors that mattered for customer experience. Elyse Hovanesian, Lyft's Product Lead for AI in Support, named two criteria in Anthropic's case study: "We tested accuracy of the response and the ability of the AI models to have the tone and persona that represented our brand." Her verdict covered both: "In both of those cases, we found that Claude models were best for Lyft's needs." That conclusion is Lyft's own, drawn from its tests and specific to its support use case.